Pointing the Sign Out User endpoint at the user who owns the API key or token making the call produces an error rather than a sign-out. The Claude platform's beta organization Users API answers that case with HTTP status 400, and the code identifying it is `cannot_sign_out_self`, with details of type `BetaCannotSignOutSelfErrorDetails`.